Parallel agent workflows, which run multiple agents at once and merge their results, are the wrong choice in four situations according to Anthropic. The first is when agents need cumulative context or must build on each other's work. The second is when resource constraints like API quotas make concurrent processing inefficient. The third is when there is no clear strategy for handling contradictory results from different agents. The fourth is when aggregation becomes too complex or degrades output quality.